Vega, a cybersecurity startup, delivers Claude inference to its customers through Amazon Bedrock. The setup has zero data retention, no training on customer data, pass-through pricing, and VPC endpoints that keep traffic off the public internet. Alongside Bedrock, the direct Claude API runs for internal tooling and Claude Code. As Vega's usage scaled, Amazon Bedrock's cross-region inference absorbed load spikes, and Vega did not have to build that capacity itself.